**Q: I'm new to building Claude plugins. If I want something that works in claude.ai chat, Cowork, and Claude Code alike, should I write skills or commands?**

Either type loads on all three surfaces. Skills, stored in the plugin as `skills/<name>/SKILL.md`, load in chat, in Cowork (tasks in the Claude desktop app), and in Claude Code. Commands, stored as `commands/*.md`, also load everywhere, though they are used differently depending on where you are.

In chat, a command is loaded as a skill, and Claude applies it when it fits the conversation. In Cowork, you run the command yourself by typing `/plugin-name:command`, with your plugin's name and the command's name filled in. Claude Code loads commands too.